**Idle, running, idle again near a spend cap**

Two idle events with a brief `running` status between them can occur in a Claude Managed Agents session (beta) that combines a budget with async tools. The `running` status follows the client's confirmation or tool result and does not have to involve a model request, so it is no proof that the cap was avoided. The earlier idle event carries `requires_action`, and the later one, marking the pause at the cap, carries `budget_reached`.